Instead of a spending summary, a household-budget app displays a Python method object. The summary file came from Claude's code execution tool, and the developer fetched it and printed `file_content.text` without parentheses.

On the object that the Files API's `client.files.download(file_id)` returns in the Claude Python SDK, `text()` and `read()` are methods, not properties, so they have to be called. There are three ways to get the content out; pick the one that suits the destination:

```python
import anthropic

client = anthropic.Anthropic()

file_content = client.files.download("file_011CNha8iCJcU1wXNR6q4V8w")

summary = file_content.text()                # text, in memory
# or: raw = file_content.read()              # bytes, in memory
# or: file_content.write_to_file("output.txt")  # saved to disk
```

Only files created by the code execution tool or skills can be downloaded, not user-uploaded ones. `client.files` requires SDK 0.124.0 or later and no beta header. The Files API is not available on Amazon Bedrock or Google Vertex AI.